**If I set up tracking carefully enough, can attribution be complete?**

No, according to the performance-report skill in Anthropic's Marketing plugin. Attribution is the practice of deciding which marketing touchpoints get credit for a conversion, and the skill states that attribution data is always incomplete. The reason it gives is tracking gaps of two kinds: cross-device gaps, where one buyer's activity is spread over several devices, and cross-channel gaps, where it is spread over several marketing channels. The skill lists this among its attribution pitfalls, and elsewhere advises using attribution directionally and not as absolute truth.